**`url`, `mount_path` and `authorization_token` in a two-repository mount (Python)**

`url`, `mount_path` and `authorization_token` are set per entry when a Claude Managed Agents (beta) session mounts more than one GitHub repository. `url` identifies the repository, `mount_path` is the directory under `/workspace` that receives the clone, and `authorization_token` is the GitHub token used to clone and push. In Python, two repositories look like this:

```python
resources = [
    {
        "type": "github_repository",
        "url": "https://github.com/org/frontend",
        "mount_path": "/workspace/frontend",
        "authorization_token": "ghp_your_github_token",
    },
    {
        "type": "github_repository",
        "url": "https://github.com/org/backend",
        "mount_path": "/workspace/backend",
        "authorization_token": "ghp_your_github_token",
    },
]
```

Fine-grained personal access tokens with the minimum required permissions are the recommended kind.